**A session in sequence: the idea-generation workflow**

The idea-generation skill in Anthropic's anthropics/financial-services repository takes a stock search through five steps.

**Step 1, search criteria.** Claude asks the user for the parameters of the search.

**Step 2, quantitative screens.** Screens are run based on the investing style chosen.

**Step 3, thematic sweep.** For thematic ideas, Claude first defines the thesis and then maps the value chain to find direct and indirect beneficiaries. It separates pure-play companies, whose business centers on the theme, from those with diversified exposure. It weighs which names are "priced in" and which remain under-appreciated, and it finishes by looking for second-order beneficiaries that the market hasn't linked to the theme.

**Step 4, idea presentation.** Every idea that passes a screen gets a heading with the company name, a long or short label and a one-line thesis. Six metrics are set against peers in a table: market cap, EV/EBITDA (enterprise value over earnings before interest, taxes, depreciation and amortization), P/E (price to earnings), revenue growth, EBITDA margin and FCF (free cash flow) yield. EV/EBITDA and P/E are marked NTM, for next twelve months. The thesis takes 3-5 bullets covering the reason for the mispricing, what the market is missing and the catalyst to realize value. Key risks and suggested next steps (a full model, deep-dive diligence or an expert call) close the entry.

**Step 5, output.** The user receives a shortlist of 5-10 ideas with one-page summaries, documentation of the criteria and methodology behind the screens, a comparison table spanning every idea, and a prioritized list of which ideas to research first.